**Is new thinking valid after an old session is repaired?**

Yes, with one condition: `thinking` that Claude produces after the repair holds up only while the history ahead of it is not altered again. Repair here means either dropping invalid blocks session-wide through `prefix_mismatch_behavior: "drop_block"`, with the `thinking-binding-controls-2026-08-01` beta, or removing them by hand. Rescuing one Claude API conversation does not protect future ones, so the code responsible for the change must be found. Failure on every single request indicates that the saved session has the edit stored in it.